**Are all-capabilities roles inspected automatically?**

*We set Inspect to Only selected roles. I figured a custom role with full capability access picks up inspection by itself, since it includes everything.*

It doesn't. With Claude Enterprise Inference hooks, which pass requests to your AI security server for an allow or deny verdict, a custom role whose **Capability access** is **All capabilities** or **All generally available** counts under **Only selected roles** only if you select it, like any other role.

Two more gaps apply in this mode. Requests with no member behind them, such as those made with API keys and Claude Tag conversations in Slack, aren't inspected. And if no member set to **Custom roles** is assigned a selected role, no member is inspected at all.